The head of an insider-risk team at a bank learns that a business unit wants an agent with its own login, working on a project for several days at a stretch. Her policies cover employees and say nothing about this.

According to Anthropic Deputy CISO Jason Clinton, agents that hold their own accounts and run multi-day workstreams already operate inside Anthropic and other organizations with tools like Claude Tag. His CISO guide to agentic AI says they need to be governed the way people are governed: identity, least privilege, monitoring, and an insider-risk program that can respond in minutes. He also suggests an order of practice. Organizations that build this muscle now, on low-risk agents, will in his view be ready to say yes when the high-autonomy use cases arrive.